**The status for our Bedrock ZDR program reads `eligible`. So it's on?**

Not yet. `eligible` is the status to check for before you opt in to zero data retention (ZDR) on Amazon Bedrock, and `enabled` means the account is opted in. Check with the AWS CLI:

```bash
aws bedrock get-trusted-access-program \
  --program-identifier anthropic-zdr-platform \
  --region us-east-1
```

Once all ineligible traffic has left the account, opt in:

```bash
aws bedrock put-trusted-access-program-account-enrollment \
  --program-identifier anthropic-zdr-platform \
  --opt-in enabled \
  --region us-east-1
```

The console works too. After Anthropic approves the account, the card under **Trusted access programs** shows **Opt in**. Click it, then click **Opt in** again to confirm. If the button is missing, use the CLI.